Any web page open in the same browser can POST to `localhost:3000` with no preflight, and a DNS rebinding page can make itself same-origin with it. Either could create sessions on a developer's Anthropic credentials. To block both, the road trip planner quickstart in anthropics/claude-quickstarts turns away `/api/*` traffic marked `Sec-Fetch-Site: cross-site`, traffic whose `Origin` differs from its `Host`, and traffic whose `Host` is not loopback and is missing from `ALLOWED_HOSTS`. A deployment on a public hostname needs that name in `ALLOWED_HOSTS`. The file that enforces these rules is `src/proxy.ts`.